**Agent SDK: does CLAUDE.md have to sit at the top of the project? And where do rules go?**

You have two valid spots. For the root project instructions file, the Claude Agent SDK accepts either `<cwd>/CLAUDE.md` or `<cwd>/.claude/CLAUDE.md`. Here `<cwd>` means the working directory you pass in the `cwd` option, or the process's current directory when you leave that option unset.

Project rules are markdown files in `<cwd>/.claude/rules/*.md`. The SDK also picks up `.claude/rules/*.md` in parent directories, so an agent started in a subfolder still gets rules kept higher up.

All of these depend on one condition: `settingSources` (`setting_sources` in Python), the option that picks which filesystem settings load, has to include `"project"`.